**"Only people invited" and "Anyone with the link" on Free, Pro, Max and Ultra**

These are the two choices for who can open a Claude artifact on the Free, Pro, Max and Ultra plans. On Free, they apply to docs, slides and sheets, and link sharing needs an account at least 30 days old. Before an artifact is shared, the menu displays "Only you." Pro, Max and Ultra users who want to give access to specific people do so by inviting them by email, a feature in beta.